**We switched off Advanced file analysis in Chat, and I expected that to disable artifacts too. Users are still getting them. Bug?**

That is expected behavior. In Claude Desktop on Claude for Government, artifacts stay available even when the **Advanced file analysis in Chat** setting is off.

The reason is where each thing runs. The file-analysis steps in Chat run shell commands and model-written code inside the sandbox, a dedicated local virtual machine. An artifact, which is an interactive page written by Claude, is displayed by the Claude Desktop application on the user's device, outside that sandbox. Turning the setting off therefore leaves artifacts available, and users can have them in both Chat and Cowork.